A seller who asks Claude to analyze an Etsy shop, set shops side by side or find competitors is making the kind of request that one skill in the Competitor Shop Tracker for Etsy plugin is written for. That skill measures a shop against a single competitor or several, looking at categories, prices, most viewed listings and public figures. Its name is compare-etsy-shops.